A help desk company is designing an assistant and would like two things from the platform: support for ongoing conversations, and a link to the tool servers it already runs on MCP. The draft architecture places everything on Amazon Bedrock.

The matching features are message threads and the MCP connector, and Bedrock supports neither of them. Google Cloud Vertex AI lacks both as well. They are in beta on three platforms: the first-party Claude API, Claude Platform on AWS and Microsoft Foundry. The beta value for message threads is `message-threads-2026-08-12`.

Since the company prefers AWS, Claude Platform on AWS, which Anthropic operates, offers both betas. One combination narrows the choice further. Server-side `fallbacks` used together with a message thread are documented for the Claude API only, so a design that relies on that pairing belongs on the first-party API.